Renata runs IT for a regional logistics firm on an Enterprise plan. A dispatcher tells her that a friend on a Pro plan can write and edit documents with Claude, yet nobody at the firm seems to have that option. The feature in question is Claude Docs, and the difference comes from the default setting. Claude Docs is offered on Free, Pro, Max, Ultra, Team, and Enterprise plans. Every plan except Enterprise has it switched on from the start. For Enterprise plans, the default changes to on as of October 15, 2026. If Renata's firm wants it sooner, an owner of the organization can enable it ahead of that date in Organization settings > Artifacts, at https://claude.ai/admin-settings/artifacts.